Design literacy is a core builder skill, according to the Claude Academy course "AI Fluency for Builders". The course ties this claim to the effect AI has on building: as AI speeds up implementation, design becomes the differentiator. In the wording of the lesson "Discernment for user experience", "When implementation is fast, experience is the differentiator." The point is listed first among that lesson's key takeaways.